**Q: What's the short checklist for handling a Claude Developer API key in a Python backend? I'm writing our team's onboarding notes.**

Store the key in a secrets manager and rotate it on a schedule. Keep it out of three places: source control, client-side code, and prompts, meaning the text you send to Claude.

In the Claude Python SDK, fetch the secret with whatever tooling your secrets manager provides, then hand it to the client through the `api_key` argument:

```python
client = Anthropic(api_key=key_from_your_secrets_manager)
```

Here `key_from_your_secrets_manager` is the value you loaded at runtime, so no literal key appears in the code. The alternative is a bare `Anthropic()`, which reads the `ANTHROPIC_API_KEY` environment variable. Add one more line to your notes: disable or delete any key that might have leaked.